**I estimated a Claude Haiku 5.5 batch at $0.05 per million input tokens, but my prompts run about 150,000 tokens each. Is my number right?**

It is too low by a factor of five. In the Message Batches API, Claude Haiku 5.5 has two price tiers, divided at a prompt length of 100,000 tokens (MTok means million tokens):

| Prompt length | Batch input | Batch output |
| --- | --- | --- |
| Up to 100,000 tokens | $0.05 / MTok | $0.25 / MTok |
| Over 100,000 tokens | $0.25 / MTok | $1.25 / MTok |

A 150,000-token prompt falls in the second tier, so budget $0.25 / MTok for input. Revise your output estimate as well, because the output rate rises with prompt length in the same proportion, from $0.25 to $1.25 / MTok.